Ask who consumes the result, and the destination of a Claude API call usually follows. When moving calls out of a Claude Managed Agents (beta) `limited` cloud sandbox, a call that belongs to no special category goes to your servers, your CI or your own machine. If a self-hosted worker makes it, the worker moves to infrastructure of your own. If the agent must have the answer while the session is under way, have your application make the call and validate the input, exposed as a narrow custom tool.